**Design principles for preventing child sexual abuse in an AI product**

A team designing safeguards for a product built on Anthropic's models can draw on published principles that span the product's life, from developing it through deploying and maintaining it. Practical mitigations against child sexual abuse accompany the principles. Anthropic has signed them and encourages such teams to take them into account. Thorn and All Tech Is Human released the set under the title Safety by Design for Generative AI.